`/login` is the Claude Code command for signing in with a claude.ai account, and it ranks below two other credential sources. Environment variables and the `apiKeyHelper` setting take precedence over it. When your Console organization has disabled API key authentication, running `/login` alone therefore doesn't help while either source is still supplying a key. Claude Code keeps sending that key, and the API keeps rejecting it.